A DevOps agent investigates outages by calling log search tools several times in a row. To save money, its developer changes the `thinking` setting midway, right when sending a tool result back to the Claude API. The request succeeds, but the response has no thinking block, and the error logs show nothing.

That series of tool calls and results is a tool loop. If the thinking setting changes during a tool loop, the Claude API can drop thinking for that request, and it does so with no error. Monitoring that watches for failed requests will miss it.

The setting should be changed between turns. The agent keeps one `thinking` configuration while Claude calls tools and receives their results, lets the turn finish, and applies the new setting when the next turn begins.